Rosa translates novels on her own and works with Claude most of the day, checking idioms and comparing drafts. She pays for the Claude Pro plan and keeps running out of usage before her work is done. Her publisher's editors don't share her account, so she is shopping for one person only.

The Claude Max plan fits her. It is a paid plan for individual consumers who collaborate with Claude frequently and need more usage for a variety of tasks, and its usage limits are higher than Pro's. Those higher limits mean fewer interruptions during deeper, longer work. If the publisher itself wanted to give Claude to its whole editorial staff, Max would be the wrong choice: organizations that want to use Claude with a team should look at the Team and Enterprise plans.